**What an `slws_` identifier marks in Claude Tag channel data**

The prefix `slws_` marks a workspace's identifier in the setting origins reported by the Anthropic Terraform provider (public beta). In the `anthropic_beta_claude_tag_slack_channels` data source, that value is the read-only string `slack_workspace_id` inside `slack_workspace`, under `items.sources.reply_mode`, `items.sources.model` and `items.sources.instructions`. The required top-level argument `slack_workspace_id` shares the name but expects Slack's identifier for the workspace, not the workspace object's `id`.

```text
items.sources.reply_mode.slack_workspace.slack_workspace_id
items.sources.model.slack_workspace.slack_workspace_id
items.sources.instructions.slack_workspace.slack_workspace_id
```